**Decision guide: whether to use a dynamic workflow in Claude Code**

Dynamic workflows are a Claude Code feature for very large jobs. Three questions help a user decide whether the feature applies and how to begin.

**Is the job too large for a single agent working in a single pass?**
That is the situation Anthropic says dynamic workflows are meant for. Anthropic illustrates it with two cases: a migration that touches hundreds of files, and a bug hunt that covers a whole service. A task that resembles either of these in size matches the purpose Anthropic describes.

**Is the account on a plan that includes the feature?**
When Anthropic announced dynamic workflows in the Claude changelog on May 28, 2026, it named Max, Team, and Enterprise as the plans on which they were available. The announcement also set the feature's status. It was labeled Beta, and access on those three plans was offered as a research preview.

**Which way should it be started?**
Anthropic gives two routes, and either one is enough.

- The first is a direct request: the user asks Claude to create a workflow.
- The second is a setting named ultracode, which the user turns on.

A developer on a Team plan facing a migration across hundreds of files, for example, meets the first two conditions and can then either ask Claude for a workflow or switch on ultracode.